Worked SQL examples in a domain reference file for Anthropic's Data Analyst plugin go from simple to complex. A SELECT/FROM/WHERE/GROUP BY/ORDER BY query using the standard filters comes first, then another common query, then a pattern that uses a CTE (common table expression):

```sql
WITH [cte_name] AS (
    [CTE_LOGIC]
)
SELECT
    [final_columns]
FROM [cte_name]
[joins_and_filters]
```

Every example is titled with its purpose. These three slots sit under Sample Queries in the data-context-extractor skill's Domain Reference File Template.